No single request in a batch should ask Claude Opus 5.6 for more than 128,000 output tokens. Review this limit in pipelines that were built for Claude Sonnet 5 or 5.5, or for Claude Opus 4.6, 4.7, 4.8, 5, or 5.5. Three of those models (Claude Opus 4.6, 5, and 5.5) add another review to the Messages API migration: look over every request that asks for fast mode.